**Q: How do I make the PKCE values in Node for a Zoom App?**

Use Node's `crypto` module. PKCE (Proof Key for Code Exchange) needs a random verifier and a challenge computed from it, and the Zoom Apps security guide in the partner-built Zoom plugin (`anthropics/knowledge-work-plugins`) generates them this way:

```javascript
const crypto = require('crypto');

const verifier = crypto.randomBytes(32).toString('hex');
const challenge = crypto.createHash('sha256')
  .update(verifier)
  .digest('base64url');

req.session.codeVerifier = verifier;

res.json({ codeChallenge: challenge, state: req.session.state });
```

The verifier is 32 random bytes encoded as hex. Hashing it with SHA-256 and encoding the digest as `base64url` gives the challenge. The verifier is kept in `req.session.codeVerifier`, while the response carries the challenge and the session's state value to the frontend.